**I inherited a Go service that sends `files-api-2025-04-14` on its Claude file uploads. I assume that's required, so I've been copying it into new code. Right?**

No, stop copying it. `files-api-2025-04-14` is the older beta header for the Claude Files API, from the period when the feature was in beta. The Files API has since left beta. Current code written with the Anthropic Go SDK calls `client.Files` and leaves that header out, which requires SDK 1.65.0 or later.

For the inherited service, migrate the existing calls off the header: bring the Go SDK up to 1.65.0 or newer, route file operations through `client.Files`, and drop `files-api-2025-04-14` from the requests.